The lead developer at an architecture firm is asked for a one-time spreadsheet of recent events in the firm's claude.ai organization. She expects to spend the afternoon writing an API client and converting JSON into rows.

For a single download, claude.ai has the audit log export. It is a feature separate from the Claude Compliance API, and it produces a CSV of organization events. It sits on the Data and privacy page under **Organization settings** in claude.ai, at `https://claude.ai/admin-settings/data-privacy-controls`. Owners and primary owners can download the file, so she needs to hold one of those roles or ask a colleague who does.

The export has a capped lookback window and gives no access to chat, file, or project content. If the request becomes a recurring, automated job, the Compliance API is the one to standardize on.